**Q: I'm wiring a Telegram channel into my Claude Code plugin. How do I link it to the server and get the user's bot token there?**

A channel lets an outside system send messages into a session. In `plugin.json`, the `server` value of each `channels` entry must match a key in `mcpServers`. Declare the token in the entry's `userConfig`, which has the same shape as the top-level `userConfig` key, and reference it from the server's `env`:

```json
{
  "name": "my-plugin",
  "mcpServers": {
    "telegram": {
      "command": "node",
      "args": ["${CLAUDE_PLUGIN_ROOT}/server.js"],
      "env": { "BOT_TOKEN": "${user_config.bot_token}" }
    }
  },
  "channels": [
    {
      "server": "telegram",
      "userConfig": {
        "bot_token": {
          "type": "string",
          "title": "Bot token",
          "description": "Telegram bot token",
          "sensitive": true
        }
      }
    }
  ]
}
```

Here `"server": "telegram"` binds the channel to the `telegram` server, which receives the token as `BOT_TOKEN`.